A firmware developer's session uses two repositories: the one he is changing and a reference library it only reads. The library failed to clone, and he is surprised that the session kept going without it.

This is expected in a Claude Code self-hosted environment (public beta, Team and Enterprise plans) with a `checkout` lifecycle hook, the operator's script that replaces the runner's built-in clone. The hook counts as failed when it exits 0 without leaving a usable checkout or exits non-zero with a status other than `108`. For a repository the session only reads from, such as one added to a running session, the runner skips it, posts a `Skipped` step to the session, tries to remove whatever the hook left at the checkout path, and continues with the remaining repositories.

If skipping leaves the session with no repository at all, the runner fails the session anyway.